**Claude GitHub App and Claude Tag code results**

The Claude GitHub App is the identity under which Claude Tag opens pull requests. When someone asks Claude Tag, which is Claude working in a team's Slack channels, to do code work, the result is usually a draft pull request opened under that app. Claude then posts the link to the pull request in the Slack thread where the request was made.